**Capping advisor calls and avoiding orphaned results**

Orphaned advisor results are rejected by the API, so a loop that stops offering the advisor tool must also remove that tool's earlier result blocks from the history. Anthropic's computer-use-best-practices quickstart does both once its conversation-level limit is hit. Two separate fields cap how often the executor model may consult the advisor model:

```
advisor_max_uses                # per-request cap
advisor_max_conversation_uses   # then the advisor is dropped
```

Related settings are `advisor_model`, `advisor_caching` and `advisor_reminder_interval`. The field that triggers the drop and cleanup is `advisor_max_conversation_uses`.